**Why does the old paging loop still run?**

A developer on a patent-search tool dropped the `files-api-2025-04-14` header and expected her `after_id` loop over stored files to fail with a 400 error. It kept working.

Her HTTP client still sends a Managed Agents header:

```
anthropic-beta: managed-agents-2026-04-01
```

Files API requests with that header, and without `files-api-2025-04-14`, receive the stable response shapes plus one compatibility allowance on `GET /v1/files`. The cursors `before_id` and `after_id` are still accepted, though they cannot be combined with `page` or `ids[]`. The list response carries `has_more`, `first_id` and `last_id` alongside `next_page`.

Later Managed Agents beta versions receive the plain shape without the allowance. Before moving to one, she should rewrite the loop to pass `next_page` back as the `page` query parameter.